Three teammates at a board-game publisher each need to deploy the same rules-lookup agent: one from CI, one from a laptop, one with a stored key. They want to know which sign-in methods will be accepted.

On the Claude API, the Anthropic Terraform provider's Claude Managed Agents resources, such as `anthropic_beta_agent` and `anthropic_skill`, take three kinds of credential:

- **A federation profile**, which suits CI. Its rule must have `workspace:developer`, and no other scope works.
- **A login** with the default scopes, which suits the laptop. Adding `--scope org:admin` is a mistake here, because it replaces the defaults rather than extending them.
- **A workspace-scoped Developer API key**.

An Admin API key is not accepted for these resources. The laptop user should also remember that a login acts with her own role, and changing an agent takes at least a developer role.